**Why small cost gaps between cache settings prove little**

Two equivalent configurations differed in cost by up to 23% within one run of a 20-issue triage job on Claude Sonnet 5.5. One was the 5-minute prompt cache; the other added keep-alive requests to refresh that cache, but none were sent because the sessions had no pauses. Since matching setups can diverge that far, gaps of a few percent averaged over three runs should not be read as clear effects in Anthropic's cache duration measurements for the Claude API.